**Q: I'm skimming the MongoDB Atlas plugin for Claude and want to know what it offers for digging into collections. Also, anything for alerts or sample data?**

The plugin's Claude marketplace listing names four data tools: `aggregate`, `aggregate-db`, `collection-indexes` and `collection-schema`. Their names match abilities in the plugin's description, which says that it can run aggregations and inspect schemas and indexes. For your second question, the same tool list has `atlas-list-alerts` for alerts and `atlas-load-sample-dataset` for sample data. Those two carry the `atlas-` prefix, while the four data tools do not.